# Short glossary for organization webhook endpoints

Organization webhooks are a beta feature of the Claude API (beta header `webhooks-2026-10-07`), managed under `/v1/organizations/webhooks`. The terms below refer to this endpoint object:

```json
{
  "id": "wep_011CZkZDf8HnUq2mTxRbVn4s",
  "url": "https://example.com/anthropic-webhooks",
  "name": "Enforcement actions",
  "description": "",
  "enabled_events": [
    "user_profile.enforcement_action_opened",
    "user_profile.enforcement_action_resolved"
  ],
  "state": "enabled",
  "disabled_reason": "",
  "created_at": "2026-10-20T19:00:00Z",
  "updated_at": "2026-10-20T19:00:00Z"
}
```

**Destination (`url`).** The address that receives events. It must use HTTPS on port 443 and a public domain name, never an IP address. No two enabled endpoints in one organization can share it.

**Subscription (`enabled_events`).** An array of event type strings, with at least one required at creation. The two user profile events shown can be registered, but their delivery isn't live and Anthropic doesn't send them.

**Signing secret (`signing_secret`).** A value prefixed `whsec_`. It is absent above because only the responses that create the endpoint or replace the secret include it. Store it securely when you receive it.

**Endpoint limit.** An organization can have up to 32 endpoints, and those with `state` of `disabled` count.

**Default workspace key blind spot.** If the default workspace's encryption key fails, and it encrypts the endpoint's name, description or signing secret, you might miss every event until the key works again. A customer-owned storage bucket's `status.healthy` stays up to date meanwhile.

**Health flag (`status.healthy`).** A field on the bucket that can show failures webhooks miss. It is `false` when the bucket failed before you added the storage events to an endpoint. It is usually `false` when buckets at several organizations, yours included, start failing on the same day, a case where both storage events and the emails might be missed.